`limit: 10` is written identically in the PHP and Ruby SDKs, where it is a named argument to a Claude Admin API list call. The accessor chains around it differ. PHP lists an Anthropic organization's members with arrows:

```php
$client->beta->organization->users->list(limit: 10)
```

Ruby makes the same request with dots:

```ruby
client.beta.organization.users.list(limit: 10)
```